Halfway through a dungeon description, the text simply ends. A tabletop role-playing tool that writes adventure modules with the Claude API keeps producing these fragments. Its developer had set a length limit and expected Claude to pace the story and wrap up before reaching it.

The limit is `max_tokens`, and the model never sees that value, so it cannot plan around it. The parameter is a backstop, not a tuning knob. Reaching it cuts the response off mid-thought, and the response reports:

```json
{ "stop_reason": "max_tokens" }
```

The tool should check for this value and count the call as a failed attempt, neither publishing the fragment nor retrying at the same cap. If modules need to be shorter, the prompt should specify the exact output shape, ideally with an example. If they need their full length, the cap has to be high enough to hold them.